**Position of a mid-conversation system message relative to `cache_control`**

A mid-conversation system message (`role: "system"` inside `messages`, Claude Messages API, supported models such as Claude Opus 5.6) belongs after the cache breakpoint. The breakpoint marks the last block that is unchanged across requests: the end of the top-level `system` field, the end of the tool definitions, or a stable point in the history.

```json
[
  { "role": "user", "content": [
    { "type": "text", "text": "Review this chapter.", "cache_control": { "type": "ephemeral" } } ] },
  { "role": "system", "content": "Use British spelling from now on." }
]
```

Nothing ahead of the breakpoint changes, so the prefix hash holds and the cache hits.